**Troubleshooting connectors on Claude Team and Enterprise plans**

*The connector is enabled, but a member can't use it.*
Enabling a connector (the "Add to your team" step, done by an Owner or Primary Owner) only makes it available to the organization. The member has to authenticate with the service individually before Claude can use it for them.

*Members can't request connectors on an Enterprise plan.*
Connector requests are off by default on Enterprise and on by default on Team. An Owner has to turn on **Let members request connectors**, after which users can select "Request" on a connector's page in the Connectors Directory.

*An admin sees that setting but can't change it.*
This is expected. The setting is editable only by Owners and Primary Owners.

*Approving a request fails with "That connector is already installed."*
The organization has already added that connector, so decline the request. Members usually can't request such a connector, and instead see a message that it's been added and that they can connect it themselves.

*Requests can't be found.*
Look on the Requests tab of Notifications in Organization settings; if a bell appears at the top of the page, select it and then Requests. Organizations with a Home page find them on that page's Requests tab instead.

*A connector's Tools tab shows nothing to set.*
Connect the service to your own account first. The tab then lists permissions by type, each set to Always allow, Always ask (previously Needs approval) or Blocked.

*A Team organization has connectors that nobody remembers adding.*
Anthropic added connectors to some existing Team organizations in November 2026. Organization settings > Connectors shows which ones the organization has and lets you remove one.